**How much cleanup does the SDK thread helper do after a bad turn? Are refusals and schema mismatches both covered?**

Refusals are covered, while schema mismatches need your attention. The SDK thread helper manages Claude API message threads (beta) for you. When a response has `stop_reason: "refusal"`, you receive it as usual, but the helper doesn't keep the refused turn, and its next turn starts a new thread.

Output that doesn't match your schema is different, because the helper can keep that response. Look at the helper's params: if they end with that `assistant` message, remove it from `messages` before you create the new thread. The create request should leave the mismatched response out and end with your last message.